**Reacting when another participant turns video on or off**

When a remote participant in a Zoom Video SDK web session switches video on, the app needs to run `await stream.attachVideo(userId, VideoQuality.Video_360P)` on its media stream and place the element it gets back into a container. When that participant switches video off, the matching call is `await stream.detachVideo(userId)`. Which branch to take is read from the payload's `action` field, `'Start'` or `'Stop'`, and the payload's `userId` says whose video changed. Both values arrive with the `peer-video-state-change` event, subscribed to through `client.on`.